To make a deferred tool easier for Claude to find in the Claude API, put common keywords in its description. A weather tool whose description contains the word "weather" is matched by `".*weather.*"`, which is the broad style of pattern that supported models, `claude-sonnet-4-6` among them, use in place of exact matches. The advice applies to the regex variant of the tool search tool, whose type is `tool_search_tool_regex_20251119`.